The slow-command reminder is a piece of text, sent as a system message, that asks Claude Opus 5.6 to make slow commands finish sooner. It addresses the model's tendency to spend a long time running tests, builds, and scripts. Send it whenever a command takes longer than 15 seconds, at most once per minute, and leave every reminder in the conversation history.